**Q: New to this. I'd like our API secrets to stay on the machine side with our self-hosted Agent Proxy. Also, if I tell the proxy to refuse secrets from org settings, does Anthropic stop holding them?**

To keep a secret on the side of Claude Code's self-hosted Agent Proxy, the proxy that runs in your network, use a secret reference.

On the second point, no. You can set the proxy to refuse secrets from your organization's settings, but with that setting Anthropic still stores what you save in your organization's settings. Refusing controls what the proxy accepts, not what Anthropic holds. A secret that should stay on the proxy's side belongs behind a secret reference and not in your organization's settings.